Each quarter Sofia, an event planner, researches venues, checks details in her browser and assembles a proposal document. She has been feeding Claude one small question at a time and stitching the answers together by hand. What she wants is to hand over the whole sequence of steps.

Claude Cowork is where she can delegate multi-step work to Claude, and Claude Academy teaches it in the course "Introduction to Claude Cowork". The lessons cover setting up workspaces, giving context, running task loops, and using plugins for research, documents and browser tasks. Those three plugin areas match the pieces of Sofia's quarterly job. The course has 14 lessons and 1 quiz and takes 2.5 hours. She can locate it by title on the "All resources" page at academy.claude.com/all.